A lab director evaluating Bluenote's agents wants to hear from a real customer before committing. Anthropic's case study on Bluenote features Guardant Health, a precision oncology company that has integrated Bluenote's AI agents across key operations. Many of Guardant's workflows involve complex scientific and regulatory documentation that must follow numerous guidelines. Kenny Speer, Guardant Health's Vice President of Bioinformatics Software Engineering, said: "Bluenote's AI agents powered by Claude generate first drafts of critical documents in minutes rather than days, while intelligently flagging areas that need human expert review." He gave a separate figure for the lab: "In lab operations, our QC agents have boosted specialized workflow efficiency by 40-50%." The director should read that percentage as Speer's claim about specialized lab workflows, and note that the documents are first drafts.